**We're deploying Claude Fable 5.2 on several clouds. I assumed one model string works everywhere, so can I hardcode it?**

Almost, but Amazon Bedrock is the exception. Five platforms identify Claude Fable 5.2 as `claude-fable-5-2`: the Claude API, Microsoft Foundry, Claude Platform on AWS, and both forms of Claude Models on Google Cloud (the Google managed one and the Anthropic managed one). On Amazon Bedrock (bedrock-runtime), you need a different string, `global.anthropic.claude-fable-5-2`.

Take care with the two AWS-related options, since they don't match. Claude Platform on AWS takes the short ID, while Bedrock's bedrock-runtime takes the longer one that begins with `global.anthropic.`. Storing the model ID as a per-platform setting handles this difference.